**Help desk reply: "Saving my agent returns `fast speed not supported for model`"**

Thanks for the details. You run self-hosted Claude Managed Agents with `inference.provider` set to `anthropic` (the Claude API), and the agent you tried to save names Claude Opus 4.8 with `speed` set to `"fast"`, the field that requests fast mode.

The error means that your server doesn't accept fast mode for that model. It refuses the setting for Claude Opus 4.8, just as the Claude API does. With `anthropic`, or with a model gateway in the `anthropic-messages` format, the server accepts fast mode by default for three models:

- Claude Fable 5.2
- Claude Opus 5.5
- Claude Opus 5

Either move the agent to one of those or remove `speed` (`Speed` in the C# and Go SDKs). You asked about Claude Opus 4.6. That save would go through, because the setting is accepted, but Claude Opus 4.6 runs at standard speed.

Two limits of this error are worth knowing. It is raised when an agent is saved, so it doesn't cover agents that already exist. If your server later stops accepting fast mode for their model, for example after a provider switch, those agents run at standard speed and no error tells you.

The save also checks your server only. The inference provider has to serve the model in fast mode too. If it doesn't, the agent saves cleanly and its turns can still fail. Keep `speed` out of the agent until you know that the server accepts fast mode and that the provider serves it.